# The three stages of the Claude Security plugin's attack surface analysis

The attack surface analysis in the Claude Security plugin for Claude Code is based on the method that Anthropic describes in its research post "Using Claude to reduce the attack surface of code". The plugin applies that method by reading code, and it omits the method's checks that build and run the code. The analysis is not a hunt for vulnerabilities, and for that reason it is no substitute for a Claude Security scan.

The work is divided into three stages, which run in a fixed order. A user may also request just one or two of them.

**Default attack surface reduction** comes first. It searches for code that is reachable under the default configuration even though default functionality never uses it. Its output is a set of patch files that close such code off, together with a regression suite for testing those patches.

**Early reachability audit** comes second. Its subject is sensitive code that an attacker can get to before login, or without any action by the victim. The stage delivers a ranked inventory that distinguishes code that has to run early from code that runs early by accident.

**Configuration interaction audit** comes last. It looks for combinations of options that turn off a security feature silently. Its findings give the exact options and values involved, and the stage proposes fixes in the form of patch files.